**On-call handoff: overnight scheduled runs**

*Illustrative shift note for a self-hosted Claude Managed Agents installation (access by request through the Anthropic account team). Scheduled deployments start a new agent session at set times.*

**Alerting changed this shift.** We can now be alerted when a scheduled run starts no session. Setup had two steps, in this order: our server's metrics went to Prometheus, and then we loaded the `CMAScheduledRunsMissed` rule from `monitoring/prometheus-alerts.yaml` in the release's archive. If it fires, look for `deployment_id` in the server's log to identify the deployment.

**21:00, digest started late.** Every server was busy. Scheduled runs let people's messages go first and wait up to 30 minutes before starting; this one waited 18. Had the schedule come due several times during the wait, it would have run once. If this delay becomes frequent, we add a server or raise `scheduler.max_concurrent_turns`.

**23:15, rate limit.** Two deployments hit it. The daily one recovered, since the server retries temporary errors every 2 minutes for up to an hour. The one that runs every 15 minutes got no retry, as is the rule for anything more frequent than hourly.

**02:10 to 04:20, all servers down.** The hourly job missed 03:00 and 04:00. Only 04:00 started afterward: the server starts just the latest missed run, provided it is less than an hour late. The daily 03:00 job was 80 minutes late and didn't start. To see what was dropped, search the log for:

```
skipped a deployment's scheduled runs
```